Removing Anthropic's Claude app from an iOS device takes three actions: press and hold the app on the home screen until a menu shows, pick "Remove App", and pick "Delete App" in the options that follow. These steps uninstall Claude for iOS, but a paid Claude subscription that is active at the time is not canceled by them.